**Our storage spans several regions and generates new host names on the fly. How do I list that in the file hosts request for a Claude connector?**

Enter a wildcard for the generated names, such as `*.downloads.example.com`. Anthropic approves a wildcard when the domain is yours and you control every name under it.

For everything else, give the full name of each host that Claude sends files to or gets files from. The limit is 50 hosts, counted across all regions. If files pass through your MCP server, include that server's host in the list too. You enter these under **File hosts** on the connector's **Settings** tab at claude.ai/directory/manage, then click **Submit for review**.